An observatory's Python scheduling agent on `claude-opus-5-6` sets caching markers on its messages and reports long telescope exposures as unfinished tool calls. The developer wants to know what changes when old turns are uploaded a second time.

With message threads (beta, header `message-threads-2026-08-12`), the SDK thread helper resends earlier turns in cases such as a replay, which rebuilds a lost thread with a new create request, and the first turn after `thread.fork()`, which copies a thread. In those requests the helper drops the `cache_control` breakpoints from the earlier turns. The newest messages, `system`, `tools`, and the top-level `cache_control` leave exactly as the agent supplied them.

Async tools get their own rule. A replay resends two kinds of block as the agent sent them: a `tool_result` block with `status: "running"`, and a later block for such a call.